A client handling failures from the MCP Events Extension (SEP-3415, Final, created 2026-10-05) distinguishes them by looking at the code, the method or the typed `data`, and not at event-specific names. Names such as `EventNotFound`, `TooManySubscriptions` and `SubscriptionNotFound` belonged to an earlier draft and were collapsed to keep the shared error range uncluttered and to let future SEPs reuse codes. The proposal left open whether new codes should be allocated at all or merged into `InvalidParams`. Its design is five general-purpose codes with a `data` discriminator, plus the base `InvalidParams` for static request errors.